**Connect storage** is the Claude Console button for linking an Amazon S3 bucket to Enterprise Frontier Safeguards (beta) customer-owned storage. To find it, open the Data retention page, select **Organization** at the top, and look under **Storage destinations**. If you already started the dialog, click **Finish setup** instead. A storage destination is the Console's record of your bucket. Be signed in to the Anthropic organization whose workspaces will use the bucket, since the IAM roles accept that organization's ID and no other.